**Why an unlisted Bash call can still succeed in the Agent SDK**

Nobody is asked to approve tool calls in a Claude Agent SDK run; there are no interactive prompts. Your configured permission rules decide instead. For anything they do not cover, a non-interactive run lets read-only commands through automatically and denies everything else, which explains why a read-only `Bash` call can work without being listed. To give a Claude Code dynamic workflow (a background orchestration script and its subagents) the tools it needs, name them explicitly in `allowed_tools` on the Python `ClaudeAgentOptions`.

```python
ClaudeAgentOptions(
    cwd=str(WORKSPACE),
    allowed_tools=["Read", "Write", "Edit", "Glob", "Grep", "Workflow"],
)
```